CrowdStrike Charlotte AI, the Claude-powered agentic security analyst listed on the Claude Marketplace, combines three components. The first is a set of turnkey CrowdStrike agents. The second, AgentWorks, is for developing custom agents. The third, Agentic SOAR, handles cross-platform orchestration and natural language interactivity. The listing presents these together as parts of the one Charlotte AI product.